A data journalist, Claire, wants Claude to pull up web pages and then run calculations on what it finds. A colleague's snippet names dated tool versions that her installed copy of the Anthropic TypeScript SDK, version 0.104.0, predates.

Two June 2026 releases close the gap. Version 0.105.0, released on 2026-06-18, added support for the new `code_execution_20260120` tool, which is the code execution tool version she needs for the calculations. Version 0.107.0, released on 2026-06-29, added support for the 20260318 web fetch tool. Moving to 0.107.0 or later gives her both.

Version 0.105.0 also changed streaming: the SDK began to parse partial tool JSON input lazily, which concerns tool input that arrives in pieces during a stream.